A Bundle error is what the Claude Tag API can return to a request that changes a Bundle's instructions, repositories, plugins, credentials, or domain entries. Every error in this group has status `400`, and the code in `error.details.error_code` identifies the cause, for example `bundle_on_call` or `cmek_not_ruled_out`. The API is in beta, requires the header `anthropic-beta: experimental-claude-tag-2026-10-21`, and is available to Claude Enterprise organizations only.